Seating charts for a concert hall are produced by an agent, and the box office wants a copy on the server's disk. The developer can already see the file in a listing but is unsure how to fetch it and what to do with the result.

For Claude Managed Agents session files, the Claude PHP SDK's beta files client provides `download()`:

```php
$files = $client->beta->files->list(
    scopeID: 'sesn_abc123',
    betas: ['managed-agents-2026-04-01'],
);
$content = $client->beta->files->download($files->data[0]->id);
file_put_contents('output.txt', $content);
```

Unlike the listing, which uses named arguments, `download()` receives the file's ID positionally. The ID comes from an entry in the list's `->data` array, here the first. What `download()` returns goes directly into `file_put_contents()`, with no conversion step in between.